**Streaming looks like a lot of event plumbing. Can I skip it?**

I've used non-streaming calls for ages because I only want the finished answer and don't care to write a handler for every event type. This is the Claude API Python SDK.

**Answer:** You can skip the plumbing and still stream. Streaming is the recommended default, and `messages.stream()` combined with `.get_final_message()` returns the complete response without any handling of individual events:

```python
with client.messages.stream(
    model="claude-opus-5-6",
    max_tokens=64000,
    messages=[{"role": "user", "content": "Write a product brief"}]
) as stream:
    final_message = stream.get_final_message()
```

What you gain over a non-streaming call is timeout protection. The result is one assembled message containing the text, tool inputs and usage.